**Matching Zoom rotation angles to OpenCV flags**

When a raw frame from the Zoom Windows Meeting SDK reports a rotation, OpenCV needs the matching flag to turn the image. A value of 270 calls for a 90-degree counterclockwise turn, 180 for a half turn, and 90 for a 90-degree clockwise turn. Values outside those three, including 0, leave the image as it was. The Zoom plugin's raw video capture guide implements the mapping with `cv::rotate` inside a function named `RotateImage`.

```cpp
cv::rotate(image, rotated, cv::ROTATE_90_CLOCKWISE);         // rotation 90
cv::rotate(image, rotated, cv::ROTATE_180);                  // rotation 180
cv::rotate(image, rotated, cv::ROTATE_90_COUNTERCLOCKWISE);  // rotation 270
```